Uninterrupted customer access to funds is essential in the crypto industry, and that is why one exchange committed to 99.9999% availability "for near-constant uptime and reliability." The statement comes from Varsha Mahadevan, Senior Engineering Manager at Coinbase, who presented the figure as a commitment the company works to achieve. It appears in Anthropic's case study about how Coinbase uses Claude.